**I build code review tooling. I heard Devin Review improved on Claude Opus 4.6 because it stopped having to chunk big diffs. Is that accurate?**

That is how the customer behind the Devin Review agent explained it in Anthropic's 1M context announcement. It said Claude Opus 4.6 with the 1M-token context window made the agent "significantly more effective." Large diffs did not fit in a 200K context window, so the agent had to chunk context, which led to more passes and a loss of cross-file dependencies. With 1M context, the customer said, "we feed the full diff and get higher-quality reviews out of a simpler, more token-efficient harness." The harness is the software wrapped around the model to run the agent.